A dispute likely to draw press, an assertion involving a patent, an opponent that is larger or better-resourced, and a counterparty who is a current customer or partner share one trait: each is a common reason to escalate regardless of the default approver. These four are offered as examples when the cold-start interview of the ip-legal plugin (GitHub repository anthropics/claude-for-legal) asks, in its enforcement posture questions, "what triggers an automatic escalation regardless of default approver?"